# Worked example: loading a refunds skill over MCP

This trace follows the host sketch in SEP-2640, the Model Context Protocol (MCP) Skills Extension (created 2026-04-23, Final). The sketch is an illustrative recommendation, not normative text. A skill is a directory with a `SKILL.md` of instructions, and the host is the application connecting the model to servers. Here the host labels one connected server `billing`.

**Step 1: load.** The model calls `read_skill`, the sketch's single loading tool, described as "Load a skill's SKILL.md into context." Both string inputs are required:

```json
{ "server": "billing", "uri": "skill://acme/billing/refunds/SKILL.md" }
```

The host finds the pair in its registry and routes by origin. A filesystem skill would be read from disk. This one is MCP-served, so the host sends `resources/read` to `billing` now, having not fetched it earlier; a verified copy in the host's cache would make the fetch unnecessary. No other tool activates a skill.

**Step 2: orient.** The host lets the model know the skill's server and base URI, for instance by including both in the `read_skill` result.

**Step 3: follow a reference.** The instructions mention `references/GUIDE.md`. No local file exists, so the model resolves the path against the skill's root directory, just as on a filesystem, and calls `read_resource`. That tool is described as "Read an MCP resource from a connected server." and also requires the strings `server` and `uri`:

```json
{ "server": "billing", "uri": "skill://acme/billing/refunds/references/GUIDE.md" }
```

**Step 4: verify.** If the skill's entry carries a `resources` array, the manifest of its files, the host checks this read against it.

`read_resource` works on any MCP resource, skill-related or not. Had the model aimed it at the `SKILL.md` URI in step 1, it would have received the text without the skill being loaded.